**Decision guide: using the organization profile for a go/no-go call**

A go/no-go is the decision to pursue or skip a grant or contract opportunity. In the grant-rfp-writer skill of Anthropic's Small Business plugin, that decision draws on an organization profile, which is assembled once and read by all later steps. Three questions show how the skill's guidance applies.

**Has the profile been built?** If it has not, the skill says that every search for opportunities is guesswork and every go/no-go is slow.

**Is the organization a nonprofit or a contractor?** The skill says to know this while building the profile, because the type determines which checks kill a bid fastest.

- For a nonprofit, the hard stops are usually eligibility and geography.
- For a contractor, the hard stops are usually past performance thresholds and bonding.

**How is the organization classified, and does it hold certifications?** The classification fields record NAICS codes for contracting and the NTEE code for nonprofits. They also record the size standard measured against the relevant NAICS code. Set-aside certifications are listed whenever the organization has any, and the skill names these:

- 8(a)
- HUBZone
- WOSB or EDWOSB
- SDVOSB
- minority-owned
- state and local equivalents

The skill singles these out with the statement "Certifications are the highest-leverage field in the profile." Its reasoning is that certifications cut the eligible universe down to something a small organization can actually compete in. It adds that set-aside solicitations are where the realistic wins are found.